# The test agent can't run anything: fix forward or go back?

Twenty minutes into a maintenance window, the engineer behind a translation-review tool opens a trial session on the new release of self-hosted Claude Managed Agents and asks the agent to run a command. Nothing executes. Her instinct is to restore yesterday's setup at once.

The prescribed order is different. When the new release doesn't start, or the agent in a test session can't run the command, troubleshoot the upgrade first. Roll back only if the cause can't be fixed.

Going back can be costly. Except for patch releases, where only the third number changes, an upgrade includes a migration, a database schema change that can't be undone. A rollback might therefore mean restoring a backup, which loses everything written after that backup was taken. Clients should keep holding their messages until a test command runs.